**Runbook: bringing a long-running file agent onto `anthropic` Python SDK 1.x**

This runbook covers a Python agent built on the beta tool runner, `client.beta.messages.tool_runner()`, that uses the SDK's agent toolset and compacted its context on the client under 0.x. Compaction is the context-management step that fires once input tokens reach a threshold.

1. **Fix the toolset constant.** Replace `READ_MAX_BYTES` with `DEFAULT_MAX_FILE_BYTES` wherever it is imported from `anthropic.lib.tools.agent_toolset` or referenced. The old name is not available in 1.x.

2. **Record the old threshold.** Suppose the agent has this line:

   ```python
   runner = client.beta.messages.tool_runner(..., compaction_control={"enabled": True, "context_token_threshold": 40_000})
   ```

3. **Check it against the floor.** The threshold carries over as the trigger value for server-side compaction, and the API minimum is 50,000. A threshold of 100,000 would transfer as it is; 40,000 has to be raised to 50,000. Mention the raised value to whoever owns the agent.

4. **Swap the arguments.** Client-side compaction and `compaction_control` no longer exist. Opt in to the server-side beta and describe the edit:

   ```python
   runner = client.beta.messages.tool_runner(
       ...,
       betas=["compact-2026-01-12"],
       context_management={"edits": [{"type": "compact_20260112", "trigger": {"type": "input_tokens", "value": 50_000}}]},
   )
   ```

   The beta flag is spelled with hyphens (`compact-2026-01-12`), and the edit type has an underscore and an unbroken date (`compact_20260112`).

5. **Inspect the surrounding loop.** If the code around the runner builds its own `messages` list, confirm that it appends all of `message.content`. The compaction blocks are part of that content, and a loop that copies only selected blocks, such as the text, drops them.